Who signed up for the charity's annual online conference, and who is listed as attending each breakout? Fatima, the fundraising manager, asks her volunteer developer to pull both lists from Zoom Events into a spreadsheet.

The developer finds the permission in the classic OAuth scopes reference bundled with the Zoom plugin in Anthropic's knowledge-work-plugins repository. An OAuth scope names what an app may access. For this task the reference lists `zoom_events_registrants:read` and `zoom_events_registrants:read:admin`, each described as "View event registrants information".

Both scopes are associated with the same pair of APIs. List registrants returns the people registered, and List session attendees returns attendees by session. Note that List session attendees sits under the registrants scopes even though its name mentions sessions; it does not appear among the APIs of `zoom_events_sessions:read`.